Every container behind an escape-room design assistant loads one shared settings file, which holds the key generated for the environment in the Console. The assistant uses Claude Managed Agents with a self-hosted environment, where tools run on the company's own machines in one container per session.

That key, `ANTHROPIC_ENVIRONMENT_KEY`, should come out of the shared file. It opens every session in the environment, so a container working on one customer's puzzle room would hold access to all the others. The launcher keeps the key for polling the work queue. Each container receives `ANTHROPIC_WORK_SECRET`, a credential tied to its own session and taken from `work.secret`.

The worker can authenticate with that secret alone from `ant` CLI 1.32.0, Python SDK 1.5.0, TypeScript SDK 0.125.0 or Go SDK 1.72.0 onward, so the image needs one of those versions or a later one.